**Pods in `Init` after an MCP tunnel certificate renewal**

`Init` is the pod status to look for on Helm once a Claude Enterprise MCP tunnel's server certificate is renewed: delete every pod still in it so that it restarts. The Docker Compose equivalent is copying the new certificate to any added hosts. Next, correct whatever stopped the daily renewal. On Helm, read the logs of the CronJob's failed Jobs and review the `cert-renew` rule in the egress policy. On Docker Compose, review the renewal schedule.